*Token counting gave me a 200 in `drop_block` mode, so my edited history on Claude Fable 5.1 is fine, right?*

A 200 doesn't show that. With `prefix_mismatch_behavior` set to `"drop_block"`, `/v1/messages/count_tokens` returns 200 even when a replayed thinking block fails the preserved-thinking check, which compares the block against the system prompt, tools and messages that came before it. The endpoint simply leaves the failed block out of the count.

It also never returns `input_transformations`, the response field that lists dropped blocks. Switch the counting call to `"error"` mode and a 400 tells you that something is broken and where. For the number of blocks lost, the counting endpoint can't help; replay the conversation on `/v1/messages` in `drop_block` mode instead.